A pager rule at an online florist wakes someone whenever a Claude security control is anything other than passing. The first alert was about the list of allowed email domains, which had nothing wrong with it.

The rule assumes two outcomes, but `rating` in Security posture results from the Claude Compliance API takes more values than `passed` and `failed`. An example response includes these two controls:

- `allowed_invite_domains` has `status` and `rating` `descriptive`, the `current_value` "example.com", and a `null` `desired_state`, meaning that no recommended value exists for this organization.
- `oauth_conditional_access` has `status` and `rating` `not_attested`, a `null` `setting_name`, and a `null` `current_value`.

A better rule tests for `rating` equal to `failed` and gives `descriptive` and `not_attested` their own handling. The alert template also has to cope with `null` in `desired_state`, `current_value`, and `setting_name`.